**`close_tab`: required input and success reply**

`close_tab`, a member of the Claude API's browser use tool, closes the tab given in its required `tab_id`. `new_tab` and `list_tabs`, by contrast, accept no input. When your executor (the code that carries out Claude's calls) succeeds at any of these or at `switch_tab`, the result content is exactly one `browser_state` block, with no text or image beside it. After closing `tab-2` and leaving one tab open, the block could be:

```json
{
  "type": "browser_state",
  "tabs": [
    {
      "tab_id": "tab-1",
      "title": "Documentation",
      "url": "https://example.com/docs",
      "active": true
    }
  ]
}
```